An app can enter a Zoom meeting through the Windows Meeting SDK without a logged-in user by supplying a meeting number, a user name and the passcode. The mode is selected on the `JoinParam` object that is later passed to `Join`:

```cpp
joinParam.userType = SDK_UT_WITHOUT_LOGIN;
```

The three values go into the fields `meetingNumber`, `userName` and `psw` of the member at `joinParam.param.withoutloginuserJoin`. That member's type, as shown in the authentication guide of the Zoom plugin in Anthropic's `anthropics/knowledge-work-plugins` repository, is `JoinParam4WithoutLogin`.